**No keys in code, no keys in env vars. Where does the Claude Platform on AWS client look next?**

It turns to the shared AWS profile, and after that to an assumed role or instance metadata. The credential chain for Claude Platform on AWS has four levels:

1. Explicit constructor arguments
2. Environment variables (`AWS_ACCESS_KEY_ID`, `AWS_SECRET_ACCESS_KEY`, `AWS_SESSION_TOKEN`)
3. The shared profile
4. An assumed role or instance metadata

Because the role and metadata source ranks last, a shared profile on the same machine comes ahead of it. If you intend a server to use its instance metadata, make sure that none of the first three levels supplies credentials.